Before relying on a cash forecast, the owner of a small translation agency wants to know exactly where each figure in it comes from. Her books are in Zoho Books, and the cash-flow-snapshot skill in Anthropic's small-business plugin spells out the calls Claude uses. Cash comes from `list_bank_accounts`, taking `current_balance` and summing it across active accounts. Accounts receivable (AR), the money clients owe her, comes from `list_invoices` with `status=unpaid`, reading each invoice's `due_date`; setting `response_option=1` returns the summed balance. Accounts payable (AP), what she owes others, is assembled from open `list_purchase_orders` plus `list_expenses` with `status=unbilled`. The organisation record comes from `get_organization`. Payables are built this way because Zoho Books offers the skill no bill object, and the forecast's sources line is meant to say so.